The mock sign-in provider ships with the self-hosted Claude Managed Agents release. It is meant for trying the server's browser console on one machine. Using it is the alternative to the sign-in setup that an administrator performs once, which covers single sign-on, serving the console over HTTPS, and adding the console's address to an application in the identity provider.